Hundreds of agent jobs run each week at an architecture firm, one for each renovation estimate. A project manager opens a single estimate and wants to see only the files that belong to that job.

Since each job is a Claude Managed Agents session (beta), the Files API can narrow its listing to it. The request is `GET /v1/files` with a `scope_id` filter set to the session ID. That filter requires the `managed-agents-2026-04-01` beta header, so the Python code uses the beta listing method and passes the header explicitly:

```python
files = client.beta.files.list(
    scope_id="sesn_abc123",
    betas=["managed-agents-2026-04-01"],
)
for file in files:
    print(file.id, file.filename)
```

Each result exposes an `id` and a `filename` for the manager's view. The filter is named `scopeId` in Java, `scopeID` in PHP, and `ScopeID` in C# and Go. From the command line, the listing command is `ant beta:files list`.